A contractor named Tomás is reviewing a colleague's pull request. It adds a lookup of the company's event notification addresses at Anthropic, and the block has nothing inside it. He wonders whether a required setting was forgotten.

Nothing was forgotten. The `anthropic_beta_organization_webhooks` data source, part of the public beta Anthropic Terraform provider, has three arguments, and all three are optional. `betas` is a List of String with extra values for the `anthropic-beta` header. `max_items` is a Number that caps how many webhook endpoints are fetched. `order` is a String that sets the sort direction by `created_at`.

If the team later wants to narrow the results, the block can set some of them:

```hcl
data "anthropic_beta_organization_webhooks" "recent" {
  max_items = 10
  order     = "desc"
}
```

The results arrive in the read-only `items` attribute either way.